An automatically raised spend limit can still show its higher amount after its expiry time has passed. The raise expires when the limit's next period starts, but the raised amount stays in place until Anthropic reverts it some time afterward. For that reason, `GET /v1/organizations/spend_limits/effective`, a beta Claude API endpoint limited to Claude Enterprise organizations, may return a past RFC 3339 datetime in the `expires_at` field of a row's `auto_raise` object.